**Case studies and quarterly business reviews for Claude Enterprise**

Short case studies from team leads are the qualitative examples that Anthropic recommends pairing with quantitative data when reporting on Claude Enterprise. Each one illustrates real impact on a team and sits beside figures such as adoption and hours saved. Quarterly business reviews are an example of the regular reporting cadence that administrators should establish to keep stakeholders informed. The quarterly rhythm is a suggestion; the recommendation is that reporting be regular.